Claude's Microsoft 365 connector links Claude to an organization's Microsoft 365 services, and it can write as well as read and search. The writing ability comes from a set of write tools. When those tools are turned on, Claude can take actions in Microsoft 365, such as sending email or updating a file, rather than only looking things up. The feature is for Team and Enterprise accounts, and members can use it only after two administrator approvals.